# Three kinds of readable leftover in srt's Windows profile grant

The profile grant of Anthropic Sandbox Runtime (srt) on Windows (alpha) lets the sandbox group read listed profile directories and denies it the exclusions, such as credential stores. When an object's access list cannot be written, a path may remain readable in three ways.

| | Open through its own access list | Protected path with an srt-written entry | Path that left the grant |
|---|---|---|---|
| Reported as | `unprotected` | among `unprotected`, named first | `staleAllow` |
| Warning | `profile_exclusion_unprotected` | `profile_exclusion_unprotected` | `profile_stale_allow` |
| On the exclusion list | yes | yes | no |
| Fields | — | `protectedExclusion: true`, `entry` | `protectedExclusion: false`, `entry` |

In the first case the grant neither opened the path nor can close it; the owner or an administrator can. Leaving its parents ungranted would close nothing, because the sandbox account can open any path whose own access list admits it. The session starts, and the srt README says to show the warning that `SandboxManager.getWindowsProfileReadWarnings()` returns.

The README singles out the second case as the one that calls for action. It has two origins: an earlier run's allow remains on a path that is now excluded and no longer writable in its access list, or a directory granted whole cannot be rewritten after something beneath it became an exclusion. The session starts here too. According to the README, refusal would cost the sandbox while closing nothing, and a per-command deny is no remedy because it needs the same access list.

For the second and third kinds, `entry` locates the leftover: `explicit` means on the object, and `inherited` means a copy handed down from a directory above that could not be taken off it.